Labor rates, line items, staffing, pricing models and price-to-win evidence are the government contracting (GovCon) needs served by one of the five skills in the GovTribe plugin, listed in the Claude marketplace on claude.com. Two jobs are ruled out by that skill's description, namely broad market research and the drafting of proposals. The skill that handles these pricing needs is `govtribe-pricing-data`.